A terminal coding assistant worked with one shell tool running on the programmer's machine. Its developer then added web lookups so it could check library documentation. Afterward, some commands ran somewhere that held none of the project's files, although nobody had added a second place to run code.

On the Claude API, the web search and web fetch tools enable code execution automatically. Code execution runs in Anthropic's sandboxed container, so an application with its own client-side shell tool now has two execution environments that share no files, variables or state.

System prompt instructions that tell the two apart are especially important here. The developer should state that `code_execution` handles general-purpose computation in Anthropic's sandbox, and that the shell tool reaches the user's local system, files and data. The prompt should also require outputs to be included explicitly in later tool calls.